**Why do I see events older than our enablement date?**

*We switched on the Compliance API in spring, yet a few Activity Feed entries predate that. I assumed this means history gets imported gradually.*

Nothing is being imported. Activity Feed recording isn't retroactive: the feed goes back no further than the first time the Compliance API was enabled for your organization, and earlier activity is never backfilled. Access Transparency events are the exception that explains early entries. When an organization is enrolled in Access Transparency, those events get recorded even while the Compliance API is off, so some can be older than your first enablement. Logins, uploads, and project changes from before that date won't show up later, however long you wait.